The write, read and list statements on the review role of an Enterprise Frontier Safeguards (EFS) customer-held S3 bucket on Claude Platform don't name the sessions they admit. They name the one they exclude, using `StringNotEquals` on `aws:SourceIdentity` with the value `anthropic-efs-review-removal`. The role's two other source identities (labels for a session's job) therefore hold the same set: writing, reading and listing cases, reading and listing responses, and writing summaries and notices, without any deletion. Those identities are `anthropic-efs-review-cases` and `anthropic-efs-review-responses`, on the role `anthropic-efs-${RoleDigest}-review`.